Bubble, the visual app builder available as a Claude marketplace plugin, gives an app's web version and its native mobile versions a single shared backend. Bubble's listing states it this way: "Your web app and your iOS and Android apps share one backend." A user who builds for the web and for both mobile platforms on Bubble therefore works with one backend across all three.